Stored values such as a workspace's `instructions` or `model` outlive a Terraform destroy in Claude Tag (beta API, Claude Enterprise organizations only), because the destroy ends management and changes nothing in the Slack workspace's settings. To wipe them, act while Terraform still manages the workspace. Be aware that the wipe can flip Claude on or off workspace-wide and doesn't succeed on a restricted runner pool. The step is to apply `settings = {}` on `anthropic_beta_claude_tag_slack_workspace` and destroy the resource after that apply.